Remote session transcripts in the Compliance API for Claude Enterprise, such as those from Cowork in the cloud, have no default retention period. Some are removed along with the thing that started them. A cloud session that Claude starts from a chat is deleted with that chat, including when the organization's custom conversation retention period deletes the chat. Sessions started by a scheduled task's runs are deleted when the task is deleted.